A podcast studio's show-notes script sat untouched for months, and now every run fails with an error from the Claude API. The request still names the model `claude-3-opus-20240229`.

That ID is Claude Opus 3, which was retired on January 5, 2026. All requests to it now return an error, so the fix is to change the model. The upgrade Anthropic recommended at retirement was Claude Opus 4.5, launched on November 24, 2025. Compared with Claude Opus 3, it offers significantly improved intelligence at a third of the cost.

One path to the old model remains for a different audience. Researchers can request ongoing access to Claude Opus 3 on the API through the External Researcher Access Program. A studio that simply needs show notes written should move its script to the newer model.